"Runtime drift: `list_changed` semantics after approval" is a discussion topic of the Model Context Protocol (MCP) Security Interest Group. Runtime drift refers to changes in a server's tools, schemas, or behavior after the server has been approved, and this topic asks what `list_changed` means in that situation. The topic's status is "Open", and no champion is assigned to it.